**The Anthropic API was unreachable for an hour. Could `cma-dispatcher` have deleted my session sandboxes during that time?**

No. `cma-dispatcher`, which gives each session of a CMA environment its own Kubernetes sandbox pod, runs a sweep every sweep interval and asks the API about the session behind each claim it manages. It deletes a claim, running pod included, on exactly two answers: the session is `terminated`, or the API returns 404 `not_found_error` with the message `Session not found: <id>`.

Every other answer keeps the claim. That covers an outage, a rejected key, and any other 404, such as an error page from a proxy in front of the API or the API's answer to an organization without the beta.